"Preparing your security program for AI-accelerated offense," Anthropic's guidance for security teams, includes a two-part practical tip for coping with more vulnerability reports. First, teams should look into open source software and third-party services that evaluate the reachability of vulnerable code. Second, they should build automated processes that continuously deliver new software updates to IT and production infrastructure. Anthropic pairs that automation with regression testing on the updates, which is how a team gains confidence that it can deploy them quickly.